An IT support lead, Helen, keeps getting tickets that say a Claude Code feature is missing. Her stock reply, "close it and open it again," resolves most of them, but a few engineers report no change after several tries.

Her reply works because Claude Code saves the feature flags it fetches from Anthropic, and those flags switch on certain features at the next start. In some setups, though, later sessions also begin without freshly fetched flags. Two examples belong in her triage notes:

- **A clean environment on every run.** A CI container, or any environment lacking the flags an earlier session saved, makes every run a first session.
- **A gateway token with no API key.** With `ANTHROPIC_AUTH_TOKEN`, no API key, and `ANTHROPIC_BASE_URL` pointing at a non-Anthropic host, Claude Code has no credential for fetching flags.

These two are examples, so other setups can behave the same way.